Backticks in the Claude API's beta header error mark the value that was refused. The `anthropic-beta` header lists the experimental features that a request wants, and a name that is invalid, or unavailable to the organization, triggers a `400` error whose message repeats that name. Sending `invalid-beta-name` yields this text:

```text
Unexpected value(s) `invalid-beta-name` for the `anthropic-beta` header. Please consult our documentation at platform.claude.com/docs or try again without the header.
```

The first pair of backticks encloses the rejected name; the second encloses the header's own name.